The catalog refresh reference belongs to the seo-ai-visibility skill in Anthropic's small-business plugin, published in the knowledge-work-plugins repository. It describes a bulk pass that scores a store's products and rewrites the worst listings in approved batches. Structured data comes after that cleanup: once the product descriptions are clean, Claude is told to add `Product` schema with `Offer`. The markup step waits for the description work and does not run ahead of it.